# Two ways to name a place on a webpage

Members of Claude's browser use tool (`browser_toolset_20260801`) that act on a location receive a `target` object. It comes in two shapes, and the difference is what each one depends on.

A `CoordinateTarget` names a position. It has `"type": "coordinate"` plus integer `x` and `y` values in viewport pixels, and its meaning depends on what happens to be drawn there. A `RefTarget` names an element:

```json
{ "type": "ref", "ref": "ref_2" }
```

Its `ref` has to come from earlier `read_page` or `find` output. Because it identifies the element itself, it keeps working through reflows and layout shifts that would make a pixel position miss, and it gives access to controls that are awkward for a pointer. On pages with a usable accessibility tree it is the preferred shape.

References have limits of their own. The application's executor issues them and remembers which node each stands for, by accessibility-node ID, stored selector, or similar. Each is valid only in the tab that produced it, and only until that tab navigates or its DOM changes materially. An executor that renumbers a tab's references before navigation silently invalidates those Claude still holds.

The members fall into three groups. Six accept either shape: `hover`, `left_click`, `right_click`, `middle_click`, `double_click`, and `triple_click`. Three require a reference: `scroll_to`, `form_input`, and `file_upload`, the last being best left disabled unless needed. Five require coordinates: `scroll`, `mouse_move`, `left_mouse_down`, `left_mouse_up`, and `left_click_drag`, whose `from` and `target` are both coordinates.

Supported models such as `claude-fable-5-2` use both styles and change between them as pages expose more or less structure. The prompt and the executor's results steer which one is chosen.